**A PHP or C# backend still needs something to serve its sandbox**

Searching the PHP or C# SDK for a way to serve a `self_hosted` Claude Managed Agents (beta) environment turns up nothing, and Java, Ruby and Rust are in the same position. Two routes are open. The `ant` CLI can act as the worker that runs tools, at the cost of not mounting memory stores. Alternatively, a small Python, TypeScript or Go process can do the job, because only those SDKs include the poller and `EnvironmentWorker`. Neither route is available on Claude Models on Google Cloud (Anthropic managed).